For a workspace to use External Storage, so that Anthropic writes its inference data to the organization's own bucket, the two must be attached. In the Anthropic Terraform provider the attachment is made on the workspace side, through `inference_data_privacy` on `anthropic_beta_workspace`. The storage being attached is the one declared by an `anthropic_beta_external_storage` resource.